Twenty-four tools, every one prefixed "RA" and suffixed "Tool", make up the tool list of one Dun & Bradstreet plugin for Claude. Names such as `RAHistoryTool`, `RAOverviewTool`, `RASearchTool` and `RAPortfolioTool` show the convention. The plugin that lists this set is D&B Risk Analytics, whose marketplace tagline is "Execute risk workflows powered by the D&B Commercial Graph™".